**Moving a personal Claude account into a Team or Enterprise organization**

Moving a personal Claude account into a Team or Enterprise organization lets a joining user bring much of their work directly into the organization's workspace, with no data export involved. Two limits apply. Not everything moves, and the move is possible only if the user has the same email address for the personal account and for the organization.